According to the `cold-start-interview` skill in Anthropic's claude-for-legal law-student plugin, setup builds a fresh study profile from the student's answers only. It does not read personal Claude history, other conversations or the home-directory CLAUDE.md. When something relevant came up earlier in the same conversation, such as a class or a bar date, Claude is told to ask before folding it in. Nothing goes into the configuration unless the student types or approves it.